Marcus maintains a support bot for a bicycle shop. Reviewing a colleague's pull request, he finds a function exposed to Claude with a two-word explanation, "order stuff", and he doubts anyone could tell from those words when the function applies.

The field to fix is `description` in the Claude tool specification, the definition that also holds the tool's `name` and `input_schema`. This field is crucial for helping Claude understand a tool. A good one covers three things: what the tool does, when to use it, and what it returns. The target length is 3-4 sentences.

Marcus suggests a rewrite: "Looks up a customer order by its number. Use this when a customer asks where a purchase is. Returns the current status and the shipping date." He also asks his colleague to give each argument its own detailed description.